**One server certificate and CA shared between Docker Compose hosts**

Sharing is the rule for TLS when a Claude Enterprise MCP tunnel grows to more Docker Compose hosts: the newer hosts use a server certificate and certificate authority (CA) that already exist on another machine. That machine is the one you set up before the others, and unless you brought your own server certificate, it is where the setup component ran. It is called the first host, and the machines that borrow from it are added hosts.